A developer adapting one of the Claude for Manufacturing skills wants its report page to look good and is tempted to pick a fresh set of colors for it. If every skill did that, a plant's morning report and its data quality report would look like they came from different tools.

The plugin settles this with one file, `shared/artifact-style.md`, inside `plugins/claude-for-manufacturing` in Anthropic's GitHub repository anthropics/claude-plugins-official. It defines the "house look", a single visual system shared across the plugin, so that every page a skill produces reads as the same product. Its instruction to the skills is direct: read the file before building any HTML artifact (the HTML page a skill produces for the user), and do not invent a new palette per skill. The developer should start from that file and reuse its colors and fonts.